A compliance counsel has confirmed that a working feed exists for one extra regulator and found nothing for a second, and she is unsure where to record either. The Regulatory Source Catalog for the reg-feed-watcher skill, part of the regulatory-legal plugin in Anthropic's claude-for-legal repository, gives each case a place in the user's regulatory-legal CLAUDE.md file. The working feed goes under **Feed configuration → Direct regulator feeds**, with four details: source name, URL, format and what it covers. The regulator with no feed goes under **Sources without feeds**, and she must decide how it will be monitored: manual checking, email or change detection. The catalog's caveats bear on that choice, since web-page change detection is not currently built in and email newsletter forwarding requires a Gmail/Outlook MCP integration.